Python code that serves a Claude Platform Linked billing (beta) customer should check for a missing token first and construct the client second. Without the check, a null value might make the Anthropic SDK use your own credential and bill you. Once the customer's OAuth access token is in hand, it goes to the client through `auth_token`:

```python
if not customer_access_token:
    raise RuntimeError("No access token for this customer")

client = anthropic.Anthropic(auth_token=customer_access_token)

message = client.messages.create(
    model="claude-opus-5-6",
    max_tokens=1024,
    messages=[{"role": "user", "content": "Draft a welcome note"}],
)
```